`betas` is an optional List of String argument on the `anthropic_beta_deployment` data source in the Anthropic Terraform provider (public beta). It lists values to send in the `anthropic-beta` header. Those values are additions: the data source always sends `managed-agents-2026-04-01`, and the provider's own `betas` are sent as well, so the argument extends that set.

```hcl
data "anthropic_beta_deployment" "example" {
  deployment_id = var.deployment_id
  betas         = var.extra_betas
}
```